**I assumed Claude would just summarize my CloudWatch logs in an automated debugging run and leave the coding to me. Is that right?**

It goes further than a summary. In the automated debugging workflow, a GitHub Action that runs daily against your production logs, Claude first analyzes the CloudWatch logs, removes duplicates and identifies the unique errors. After that, Claude attempts to fix each error by modifying the appropriate code in your repository. Keep in mind that each change is an attempt at a fix. The changes are committed and submitted as a pull request, where you can verify them before merging.